No local change helps when an organization has not yet had memory enabled on self-hosted environments, says the runbook for the self-hosted sandbox demos in anthropics/claude-quickstarts. The gap shows up at session creation. Attaching a memory store by passing `--resource` to `ant beta:sessions create` fails with status 400, and the error text reads `resources are not supported with self-hosted environments`.